The Claude API restrictions on `limited` cloud sandboxes in Claude Managed Agents (beta) take effect on a schedule. Until December 14, 2026, the only errors in force are those marked "already fails", such as the 403 on Claude API calls that write to memory stores. Starting on that date, the remaining errors arrive at sandboxes in stages. A restricted call should therefore be moved out of the sandbox even when it currently succeeds.